**It's only a bug fix, so I can skip the changelog note in the Anthropic Python SDK repo, right?**

Not if users can see the difference. The CLAUDE.md contributor guide of anthropic-sdk-python says that user-visible changes get a changelog note, even when they fix a bug. The test is whether the change is visible to people using the Anthropic SDK for Python, and the label "bug fix" doesn't exempt it.

One example the guide names is a different exception type: if your fix makes the SDK raise another exception type than before, it needs a note. Keep in mind that `CHANGELOG.md` itself is written by release-please, which rewrites it in each release PR, so a manual edit to that file is overwritten or conflicts.